**My token dashboard parses stream events as they arrive, but the thinking count is missing from nearly all of them. Do I need a beta header?**

No header is needed; you're looking too early in the stream. The Messages API added `usage.output_tokens_details.thinking_tokens` on May 27, 2026, and on streamed responses the breakdown appeared only on the final `message_delta` event. Have your parser read it there.

The value reported how many of the billed output tokens were extended thinking. It was a breakdown of output tokens already billed, so don't add it on top of your output total. With 3,000 billed output tokens and a `thinking_tokens` value of 1,800, those 1,800 are part of the 3,000.